Latency optimization is a recipe in the Advanced Techniques category of the Claude Cookbooks (GitHub repository anthropics/claude-cookbooks), stored at `latency_optimization/latency_optimization.ipynb`. It works through the latency levers on an agent and measures three things: time to first token, task time and accuracy. Those measurements are used to pick the fastest configuration that clears the developer's quality bar.